Elation Health's Clinical Insights, a chart summary feature now running on Claude Haiku 4.5, became faster when it was migrated to Claude: the median time to start seeing insights dropped by 61%. The user interface also streams responses, so clinicians can begin reading answers as they generate. Anthropic's customer story says the two together connect the workflow more naturally to a live visit.